"Subscribe in onUserVideoStatusChanged, NOT onUserJoin" is the critical rule in the Zoom plugin's Windows video-rendering example for the Zoom Video SDK, part of Anthropic's `knowledge-work-plugins` repository. The rule concerns remote users' video. Its stated reason is timing: video may not be ready yet when a user joins. The example therefore waits for the video status change and subscribes once the video is confirmed on:

```cpp
ZoomVideoSDKVideoStatus status = user->GetVideoPipe()->getVideoStatus();
if (status.isOn) {
    // NOW it's safe to subscribe
    SubscribeToUser(user);
}
```